**I wrapped `callTool` in try/catch in my TypeScript MCP client, but tool failures never reach the catch block. Bug?**

That is expected. In a TypeScript Model Context Protocol (MCP) client, a tool that fails returns a result with `isError` set rather than throwing, so you must check `result.isError`. The "Build an MCP client" tutorial passes the flag on to Claude when it builds the tool result, where `toolResultContent` is its helper for the result's content:

```typescript
toolResults.push({
  type: "tool_result",
  tool_use_id: toolUse.id,
  content: toolResultContent(result),
  is_error: result.isError === true,
});
```

Keep the try/catch as well. `callTool` throws a `ProtocolError` if the server rejects the call or the result doesn't match the tool's output schema.